# Design note: how Claude Code's plugin commands handle saved options and secrets

Plugins declare their settings as `userConfig` options in the manifest, and a manifest can mark an option as sensitive. Two shell subcommands deal with the stored values.

## Display: `claude plugin configure`

This command (Claude Code v2.1.285 or later) shows an installed plugin's options and whether each is set. It can also save values piped in on stdin. How much it reveals depends on the output mode.

| Mode | Saved non-sensitive values | Text of sensitive values |
| :- | :- | :- |
| No flags | Not printed | Not printed |
| `--json` | Included | Never included |

The unflagged listing conveys status through labels alone. An option shows `required` or `optional` first, `sensitive` next if it applies, and `set` or `not set` last. You can therefore learn that a secret has been supplied without seeing it.

## Access: `claude plugin restore-set-aside`

An organization may replace a plugin marketplace with one that has the same name. Claude Code then sets options and secrets aside, and `claude plugin restore-set-aside <plugin>@<marketplace>` (v2.1.321 or later) is how you restore or delete them.

Restoring grants access by id. Whichever plugin is installed under that `name@marketplace` id can read the restored values, even if it comes from the replacement marketplace. If you don't want that, the alternatives are to leave the values set aside or to delete them with `--discard`.

A restore doesn't guarantee that every older value returns. Where the id already holds a value for an option, that value can be kept and the set-aside one dropped.